**What status codes does tokenCheck return when token retrieval fails in the Zoom plugin's Redis example?**

Either 401 or 500, depending on how it fails. `tokenCheck` is the Express middleware that manages tokens in the Server-to-Server OAuth with Redis example of the Zoom plugin, a partner-built Claude plugin in Anthropic's knowledge-work-plugins repository.

When the result of `getToken()` contains an `error`, it returns HTTP 401:

```javascript
return res.status(401).json({
  message: `Authentication failed: ${error.message}`
});
```

If an exception is thrown while getting the token or caching it with `setToken`, it returns HTTP 500:

```javascript
return res.status(500).json({
  message: 'Token generation failed',
  error: err.message
});
```

In both cases the middleware returns without calling `next()`.